**Telling who sent each message**

To separate what the person sent from what the assistant replied in a chat's history, check one field per message. It has two possible values: `"user"` marks a message from the user, and `"assistant"` marks one from the assistant. No other sender value is defined. In Anthropic's Compliance API, the Get chat messages endpoint returns the history as the `chat_messages` array, and the field naming the sender on each entry is `role`.